A data engineer maintains an MCP server, a tool provider that Claude Code connects to. One of her tools runs in the background and returns very long query dumps. After her users updated, she noticed that the biggest results were landing in a file, and she wants to know why and whether she can change it.

Claude Code 2.1.346 changed how it handles results of background MCP tools. Any result over 50,000 characters is now saved to a file. The purpose is to use less context.

The threshold can be raised by the tool itself, with `anthropic/maxResultSizeChars`. If her tool's results regularly pass 50,000 characters and she wants a higher limit before they're saved to a file, she sets `anthropic/maxResultSizeChars` on that tool.